Aggregation, or a similar privacy-preserving technique, is the kind of method Anthropic uses to keep an analysis anonymized when survey responses are studied together with identifiable account information. The commitment is conditional: it describes what happens if Anthropic carries out such a combined analysis. It covers responses from sessions completed in December 2025 in Anthropic Interviewer, which is Anthropic's research survey tool for people on the Claude Free, Pro and Max plans.